An empty pair such as `<system-note></system-note>` can appear in a Compliance API remote session transcript (Claude Enterprise only) because the transcript may drop some or all of the text between Anthropic-added tags while keeping the tags. No field marks the omission. The empty pair is not proof that anything was removed, and the tags are not proof of authorship, since a person can type them too. Scans and reviews should cover whatever text lies between the tags.